**Q: I've written plenty of dashboard configs by hand. Why does the Databricks plugin for Claude insist on a dedicated skill for Lakeview dashboards?**

The reason given is the format. The `databricks-aibi-dashboards` skill is for creating Databricks AI/BI dashboards, and its description says it must be used when creating, updating or deploying Lakeview dashboards because Databricks dashboards have a unique JSON structure. That instruction covers all three operations, so changing or deploying an existing dashboard falls under it just as building a new one does. The description also carries a warning marked "CRITICAL" that all SQL queries must be tested. Lakeview here refers to Databricks' managed AI/BI dashboards.